A hobbyist named Wen keeps the details of her Model Context Protocol (MCP) server in a README: its name, how to start it, which environment variables it reads. She wonders what structure a catalog would need in order to read those details by machine.

The MCP Registry, the official metadata repository for public MCP servers (currently in preview), stores them in a standardized `server.json` format. It holds four kinds of information. The first is the server's unique name, such as `io.github.user/server-name`. The second is where to locate the server, for example an npm package name or a remote server URL. The third is execution instructions, such as command-line args and env vars. The last is other discovery data, including a description and the server's capabilities. Wen's README facts map onto those four groups.